An amateur historian's research tool loads a long transcribed ship's log into Claude's instructions. The user asks something, reads old maps for half an hour, then asks again. The developer wants the stored log to survive those pauses.

Manual prompt caching in the Claude API lets a content block set its own TTL (time-to-live). The default is 5 minutes, shorter than these gaps, and `"ttl": "1h"` raises it to one hour. A complete call in the Python SDK:

```python
response = client.messages.create(
    model="claude-opus-5-6",
    max_tokens=16000,
    system=[{
        "type": "text",
        "text": "You are an expert on this large document...",
        "cache_control": {"type": "ephemeral", "ttl": "1h"}
    }],
    messages=[{"role": "user", "content": "Summarize the key points"}]
)
```

The log goes in the `text` field, and `system` is a list so that the block can hold `cache_control`. The text must stay identical between calls, since any byte change in the prefix invalidates everything after it.